**Q: The preview site from riv2025-long-horizon-coding-agent-demo still shows an old version. I think I can clear the CloudFront cache myself without doing a whole `make reset`. True?**

True. The CLAUDE.md of Anthropic's archived re:Invent 2025 demo gives two fixes for CloudFront returning old content. One is `make reset`, which includes cache invalidation. The other is a manual invalidation with the AWS CLI, where `DIST_ID` stands for your distribution's ID:

```bash
aws cloudfront create-invalidation --distribution-id DIST_ID --paths "/*"
```

The two differ in scope. Besides invalidating caches, `make reset` deletes the `agent-runtime` branch, closes open `agent-building` issues, removes SSM parameters and empties the screenshots and previews buckets.